**Q: My extractor from the claude-cookbooks knowledge graph guide keeps skipping relationships that are plainly in the text. Is that normal, and can I push it to catch more?**

It matches what the evaluation README in Anthropic's claude-cookbooks repository describes. The README calls relation recall "the hard number", because the extractor tends to be conservative and prefers fewer high-confidence edges (links between entities) over exhaustive coverage. In the baseline recorded with `claude-haiku-4-5`, relation recall was 0.55–0.70 while relation precision was 0.70–0.85.

You can tune the extraction prompt for higher recall, for example with an instruction such as "extract every stated relationship, even minor ones". The README notes that this trades precision for recall.